Impact and urgency are the two factors that set a ticket's priority, on a scale running from P1 to P4. Alongside the priority, the ticket is labeled with a required primary category, a secondary category if one is wanted, and the product area it belongs to. These instructions to Claude make up the categorize-and-prioritize step of ticket-triage, a skill in the customer-support plugin from Anthropic's anthropics/knowledge-work-plugins repository.